Late in diligence, a deal lawyer finds a folder of side letters and amendments, plus a heavily negotiated joint venture agreement. Pressed for time, he considers feeding all of it to the review software.

The ai-tool-handoff skill in Anthropic's corporate-legal plugin says not to. It lists three kinds of material that should not be handed to a bulk-review tool such as Luminance or Kira. The first is bespoke or heavily negotiated documents, which covers his joint venture agreement. The second is side letters and amendments, which the skill calls context-dependent, since tools miss their interaction with the main agreement. The third is anything where the question is "what does this mean for the deal" and not "does this clause exist". The skill's view is that these tools find clauses well and are less good at judgment.